A full briefing on a company starts with a 2–3 sentence Snapshot and ends with 2–3 specific, signal-backed actions under Recommended Next Steps. Between them sit Key Details, CRM & Ownership, Scores (raw values or percentiles), Signal Highlights (3–5 most important signals, dated), Top Contacts (the top 5, with new arrivals and departures flagged) and RoomieAI Research. This layout is the Account Overview template that Claude follows in the account-research skill of the Common Room plugin, from Anthropic's knowledge-work-plugins repository.